Claude Code skills come with a simple rule of thumb for deciding when to create one: anything you find yourself explaining to Claude repeatedly should be written as a skill. A skill is a markdown file, `SKILL.md`, that teaches Claude the task once, after which Claude applies it automatically whenever it is relevant. A commit message format you restate on every commit is a typical case.